**Detecting a refusal or a truncated answer**

A declined request, a normal finish and a response cut off at the output token limit can be told apart in a Claude Agent SDK result. They show up as `refusal`, `end_turn` and `max_tokens`, the common values of `stop_reason`. The field can be empty, typed `string | null` in TypeScript and `str | None` in Python, and it is `null` on the result Claude Code synthesizes after a session crash. Error results produced by the loop reuse the last assistant response's value. Python's refusal test is `stop_reason == "refusal"`, and TypeScript's is:

```typescript
stop_reason === "refusal"
```